**`read_console` and `read_network` are opt-in**

`read_console` returns a tab's console entries and `read_network` returns its network requests. Both are members of the browser use tool on the Claude API, and both are disabled by default for two reasons. Not every browser automation stack can supply those logs, and the logs increase the amount of page-controlled content that reaches Claude. Enable them only if the executor that runs your browser implements them and the task calls for them.

```json
{
  "type": "browser_toolset_20260801",
  "configs": {
    "read_console": { "enabled": true },
    "read_network": { "enabled": true }
  }
}
```